**The Marketing plugin is optional for competitive comparisons**

The Marketing plugin ships with `/competitive-brief`, a skill already structured to read a competitor's public materials against your positioning, but Claude Cowork does not require it to build a competitive comparison. If your admin manages plugins and has not made this one available yet, skip installing it. A plain prompt that supplies the competitor's materials and your positioning doc, and asks for a PowerPoint deck and an Excel matrix, works without the plugin.